How should system prompt rules and formatting instructions be written for Claude Sonnet 5.6? Both questions have model-specific answers from Anthropic, and so do questions about safeguard refusals, progress updates and reports, research and long agent tasks, computer use, unrequested changes, effort, and reducing thinking. The general prompting techniques come second for this model. The place to start is the guide titled "Prompting Claude Sonnet 5.6."